Twenty-four tools make up the toolset of one TikTok Shop plugin in the Claude marketplace. Some concern account checks, stores, products, listings, orders and shop performance, while others concern affiliate setup, creators, samples and outreach. The plugin that lists these 24 tools for Claude is AfterShip Channels for TikTok Shop.